**Later turns in refusals and fallback**

Later turns are the messages in a conversation that come after a Claude model refused a request and a fallback model answered it instead. Claude Platform's guidance for them is short: keep the conversation on whichever model gave the answer. If Claude Opus 5 declined and `claude-opus-4-8` replied, the later turns belong on Claude Opus 4.8. Server-side fallback applies this with sticky routing, client-side fallback applies it with its fallback state, and a retry written in your own code should follow it too.